About 30 percent more output tokens bought roughly a halving of sessions that ended with work the agent could have continued. Anthropic measured that trade on Claude Fable 5.2 at `medium` effort, replaying recorded agentic coding sessions. The gain was uneven across kinds of ending: permission requests and offers to continue mostly disappeared, while endings that itemize the leftover work and halt remained. The change under test was a version of the "Finishing work" system prompt text, which instructs the model to keep going while it owes work.